**Results of calls that the service handles itself (Managed Agents on Amazon Bedrock)**

Some tool calls are run or ended by the service: memory tool calls are one case, and built-in tool calls that get denied or interrupted are another. Their results link back to the originating `agent.tool_use` event by `tool_use_id`, report failure in `is_error`, and hold their output in `content`. In the beta List Events response for Bedrock sessions, such a result has the type `agent.tool_result`:

```
GET /anthropic/v1/sessions/{session_id}/events?types[]=agent.tool_result
```